**Who Touches `data/`? File Access in the MCP Tunnel Stack**

MCP tunnels on Claude Platform (research preview) can be deployed with Docker Compose as a group of hardened containers on one host. The same configuration can be repeated on further hosts for availability. A useful way to understand the programmatic-access layout is to follow what each container may read or write.

All three tunnel containers (`setup`, `cloudflared` and `mcp-proxy`) use digest-pinned images and share these settings:

```yaml
user: "65532:65532"
read_only: true
security_opt:
  - no-new-privileges:true
cap_drop:
  - ALL
```

The filesystem is read-only, the user is non-root, every Linux capability is dropped, and privilege escalation is disabled. Because the processes run as UID `65532` and need to write to `data/`, the host directory is given that owner:

```bash
mkdir -p mcp-tunnel/{config,data}
cd mcp-tunnel
sudo chown 65532:65532 data
```

The mounts then differ by service. The `setup` container, which provisions the tunnel's credentials, mounts `./data:/data` without a read-only flag. The `mcp-proxy` container gets two read-only mounts:

```yaml
volumes:
  - ./config/mcp-proxy.yaml:/etc/mcp-gateway/config.yaml:ro
  - ./data:/data:ro
```

The `cloudflared` container mounts no volumes. It receives its credential through the `TUNNEL_TOKEN` environment variable and runs `tunnel --no-autoupdate run --url http://localhost:8080`. What it shares with the proxy is a network namespace: `network_mode: "service:mcp-proxy"` makes `localhost:8080` arrive at the proxy.

This arrangement is one reference approach. Adapting it to an organization's security requirements is the operator's responsibility.